**What habits is Claude told to avoid when it writes with the executive-briefing skill?**

The style guidelines of the executive-briefing skill in Anthropic's claude-agent-sdk-demos repository have a "Don't" list with five items. Claude is told not to use jargon or technical terms without explanation, and not to include lengthy background, which should be handled by linking to an appendix instead. It is also told not to bury the recommendation and not to use passive voice. The last item excludes any information that doesn't drive a decision. The jargon rule carries a condition: it targets technical terms that are left unexplained.